`runner-scaffold.mjs`, the eval runner template in the claude-api skill, comes with these properties built in:

- rep-aware filenames with resume
- frozen-pairwise-reference handling
- a read-only `_state.json`
- jittered backoff
- a per-case wall-clock ceiling
- a served-model assertion
- a harness-integrity gate
- a failure sidecar

They are already shaped for hillclimbing, the loop that adds new variants of a Claude app's harness and compares them with the baseline. As a result, a later `v2` variant costs one flag and no refactor.